**`thread_not_found` right after a replay**

On a message thread (beta, Claude Messages API), a replay resends the full conversation in a new create request after a `thread_not_found` error. If the continue request that follows the replay returns `thread_not_found` again, the API may be unable to store that conversation. A very large conversation is one example. Send the conversation without the `thread` field in that case.